Ingrid, a QA lead, wants to know which company rules are live in the first moments after her testers reopen Claude Code each morning.

On launches with cached server-managed settings (the console policy on Team and Enterprise plans), the cache applies immediately while Claude Code fetches fresh settings in the background. These parts wait until the fetch confirms the payload:

- Cached `modelPricing` and `managedMcpServers` values
- Environment variables that Claude Code withholds
- Removal, repositioning or disabling of the built-in guard by a cached plugin list
- On a machine where an endpoint-managed source (MDM or a managed settings file) lists or enables its own plugins, the organization standing of a plugin that only a cached list enables

Values withheld at startup stay withheld until a fetch succeeds, so Ingrid's test plan should treat these items as pending until then.